**MCP URL-mode elicitation in Claude Code**

URL-mode elicitation lets an MCP (Model Context Protocol) server ask Claude Code to open a browser-based flow. Claude Code 2.1.281 (September 23, 2026) added it for connections that use the 2026-07-28 protocol version. When the server has no way to confirm that the flow completed, Claude Code does not leave a waiting dialog on screen.